Migration acceleration, as Anthropic's guide "Scaling agentic coding across your organization" uses the term, is the reduced time to migrate off legacy codebases onto modern systems. Onboarding speed, another measure in the same guide, looks at time to productivity for new hires. The guide lists both among the ways that teams are quantifying the impact of agentic coding beyond lines of code.